A retired teacher keeps a family history as a PDF that a cousin locked before emailing it. She has the password, but she is tired of typing it every time and wants a copy that opens directly. The pdf skill in Anthropic's anthropics/skills repository, which holds Claude's instructions for PDF tasks, lists a "Remove password" command for the command-line tool qpdf:

```bash
qpdf --password=mypassword --decrypt encrypted.pdf decrypted.pdf
```

She replaces `mypassword` with the one her cousin sent. The `--decrypt` option comes next, followed by the locked input, `encrypted.pdf`, and the name of the unlocked output, `decrypted.pdf`. The condition matters: this command removes a PDF's password given that password, which is supplied through `--password=`. It works for her situation because she already knows what to type there.